**A kept change's share**

In a measured latency-optimization search for a Claude API workload, a share is the figure reported for each change kept in a chosen result. It is the movement in the result's seconds, quality and cost per task when that one change is removed and everything else stays on. Shares are measured on the project's eval. They need not add up to the result's whole gain over the baseline (the current setup), because the changes interact with each other.